**Rejected, replaced, adapted, or absent: how limits show up on Claude in Microsoft Foundry**

Limits on Claude in Microsoft Foundry do not all surface the same way. Some apply only to deployments hosted on Azure, and others apply to deployments hosted on Anthropic as well.

**Rejected.** On Azure hosting, the web tools stop at their basic versions: `web_search_20250305` for search and `web_fetch_20250910` for fetch. Asking for a later version returns `400 Bad Request`. The capabilities that come with later versions (dynamic filtering, response inclusion, cache bypass) therefore need a deployment hosted on Anthropic.

**Replaced.** An image returned by an MCP tool gets no such error. A deployment hosted on Azure substitutes text for the image and the request proceeds, so error handling has nothing to catch.

**Adapted.** Claude Code detects Azure hosting and changes its feature set to fit, automatically.

**Absent under both options.** Switching hosting does not bring back the Admin API, the Advisor tool, Claude Managed Agents, the Compliance API, the Models API, or the Message Batches API. Three more unsupported features come with another route:

- For server-side fallback through the `fallbacks` parameter, implement the client-side fallback pattern.
- For Signing in with Claude, create the app in an organization on the first-party Claude API.
- For the `/v1/user_profiles` endpoints, create profiles on the Claude API.

Most Claude features are supported on Foundry. To check one that is not named above, open that feature's page and read its **Availability** section, which shows Foundry support and the hosting option involved.